Before signing a contract, a procurement lead at a retail chain looks over a vendor's proposal, which says several of its engineers passed an exam on Claude. She asks herself whether that exam was supervised, or whether anyone could have sat it in a colleague's place.

Anthropic states that exams for the role-based Claude certifications are proctored and identity-verified. Proctored means the test is supervised while it is taken, and identity-verified means the candidate's identity is checked. Delivery of the exams runs through Pearson Professional Assessments. The certifications in question, open to Claude Partner Network members, are Claude Certified Associate: Foundations, Claude Certified Developer: Foundations, Claude Certified Architect: Foundations, and Claude Certified Architect: Professional. If the vendor's engineers hold one of these, they passed a supervised exam with an identity check.